On Claude Models on Google Cloud (Anthropic managed), model IDs are written exactly as the Claude API formats them. For models before the Claude 4.6 generation, that means a hyphen and a snapshot date at the end: `claude-{name}-{major}-{minor}-{YYYYMMDD}`. For the 4.6 generation and later, it means the dateless `claude-{name}-{major}[-{minor}]`. The match with the Claude API holds on both sides of the 4.6 boundary.